**Questions and answers on how a generated protocol justifies a study**

These answers describe the clinical-trial-protocol skill, a Claude Code skill in the healthcare plugin of Anthropic's GitHub repository anthropics/healthcare, which drafts preliminary protocols for drug and device trials.

**How long is the Study Rationale, and what order does it follow?**
Section 2.1 is written as two to four paragraphs. It starts with the clinical problem, moves to the evidence gap, explains why the study is being done now, and closes on the study's impact.

**Where does the fuller account of the disease go?**
It goes in the Disease/Condition Overview, the first part of the Background. That part covers definition, classification and pathophysiology, then natural history and progression. It reports prevalence, incidence, demographics and risk factors, and measures burden by mortality, morbidity, effect on quality of life and economic cost. Diagnostic criteria, staging systems and biomarkers complete it.

**Is there a second rationale later in the Introduction?**
Yes. Part D of the Background is the Rationale for Current Study Intervention. It explains why the intervention is biologically plausible for the indication and what evidence supports that hypothesis. It identifies what is new, such as being first in the indication, using a new dose or regimen, or enrolling a new population. It also defends design choices: a randomized controlled trial or a single-arm study, the comparator and the duration.

**How are earlier trials used?**
Part E, Similar Clinical Trials and Lessons Learned, takes three to five trials from the skill's Step 1 research. Each is listed with its NCT registry number, title, sponsor, design, N and key results. The protocol then states what those trials taught and how the current study differs from them.